**Claude refuses sign-in after our issuer change**

*Published split metadata for our MCP tunnel (Claude Enterprise). The browser login finishes, then Claude rejects it. The redirect still carries `iss=https://sso.example.corp:8443`. Related?*

Yes. Split metadata moves `issuer` to the route's tunnel hostname, such as `https://auth.abc123.tunnel.anthropic.com`. Any `iss` value (RFC 9207) in the redirect after sign-in has to match that new `issuer` exactly, or Claude refuses the sign-in. Yours still shows the old value. If your authorization server adds its own issuer to the redirect, as Keycloak does, use Tunnel OAuth configuration instead.

Two more things depend on the change. When the authorization server writes `issuer` into its tokens, the MCP server must accept the old and the new value alike. Every other application that validates `issuer` also needs a check.